An expense report agent streamed a reply in which one model reasoned, called a tool, then declined, and another model finished. What goes back next turn? For server-side fallback (Claude API beta, `server-side-fallback-2026-07-01`), the last `fallback` block, which marks the handover, is the dividing line. Ahead of it, leave out `tool_use`, `thinking`, `redacted_thinking` and `connector_text`, and send no `tool_result` for a dropped `tool_use`. A `server_tool_use` block there stays together with its result and is removed only when it has none.

This Python handles the four unconditional removals on a turn that has a `fallback` block:

```python
DROP = {"tool_use", "thinking", "redacted_thinking", "connector_text"}
last = max(i for i, b in enumerate(content) if b["type"] == "fallback")
content = [b for i, b in enumerate(content)
           if i > last or b["type"] not in DROP]
```

If the request enables Resumable Messages, different rules decide which blocks stay.